**Finding out which browser tabs are open**

To see all open tabs, each with its tab_id, title and URL, the Claude beta Messages API provides a dedicated tool in its `browser` toolset. A tab_id is the identifier that other browser tools, such as `read_console`, accept to choose a tab. The tool that produces this listing is named `list_tabs`, and it takes input of type `BetaBrowserListTabsInput`.

```json
{
  "type": "tool_use",
  "id": "example-id-2",
  "input": {},
  "name": "list_tabs",
  "toolset_name": "browser"
}
```